An office administrator has an idea for a small game but has never written a line of code. She assumes that setting up a project, with all its parts and folders, is beyond her.

Windsurf, an AI coding platform powered by Claude, was tried on people in her position. Jeff Wang of Windsurf described the test in Anthropic's case study: "I had our recruiters who've never programmed try it. They started building games right away. It just worked." He listed the setup work the platform handled: "It gets all the right libraries, creates the files and folders, even writes the documentation." Libraries are ready-made code that a program relies on. Wang concluded, "Anybody can be a developer with this." This is his account of Windsurf's own recruiters, and the case study says the platform has value for both experienced developers and newcomers.